**Q: Getting `ClaudeError.attestationUnsupported` in the simulator. What does `.appAttest` actually require?**

That error is expected there. In Claude for Foundation Models, the beta Swift package for the OS 27 betas, simulators and hardware without a Secure Enclave throw `ClaudeError.attestationUnsupported`. Keep `.apiKey` for simulator iteration.

The `.appAttest` auth mode needs three things:

1. **A registered app.** Register the app's team ID and bundle ID in the Anthropic console. The client ID it issues is public configuration and is safe to include in the app binary.
2. **The App Attest capability.** Add the entitlement `com.apple.developer.devicecheck.appattest-environment`, which requires an explicitly registered App ID.
3. **A physical device.**

With those in place, create the model like this:

```swift
ClaudeLanguageModel(name: .sonnet5, auth: .appAttest(clientID: "clid_..."))
```